Signing off on a multi-agent plan in Claude Managed Agents (beta) takes an instruction from you: have the agent lay out what it intends to run and hold until you approve. The instruction is needed because writing the program and launching it happen within one agent turn, with no approval step between them. The remedy for an unapproved launch is asking the agent to stop that workflow run.